**JWT authentication in Zoom Meeting SDK apps**

JWT, short for JSON Web Token, is the form of authentication that the Zoom SDK uses for Meeting SDK apps, according to the "Authentication Flow Pattern" guide for Windows in the Zoom plugin for Claude (in Anthropic's `knowledge-work-plugins` repository). The guide places authentication ahead of any meeting activity: it is "the first required step before joining meetings." The token is handed to the SDK through the `SDKAuth` call.